The `model` field of a sub-agent's `AgentDefinition` selects the model on which that sub-agent runs. Anthropic's Agent SDK workshop (anthropics/agent-sdk-workshop, Python) recommends `"haiku"` as the usual value for sub-agents, on the grounds that it is fast and cheap:

```python
model="haiku",
```

The workshop advises moving up to sonnet or opus only if the sub-agent needs heavy reasoning.